On Monday an estimating supervisor read advice to quote a shaft job. On Wednesday the customer confirmed the material, and he needs to know how the new detail is handled and whether Monday's advice still stands.

Step 3 of the bid/no-bid process in the `customer-inquiry-intake` skill, from Anthropic's Claude for Manufacturing plugin, treats a customer's answer as new source material. The answer re-enters extraction, where facts are pulled from what the customer sent, and carries its own source reference. The recommendation is re-scored on the fuller picture. The answer revises the existing inquiry and never opens a new one.

Where the answer flips the recommendation, the skill tells Claude to say so plainly and say why. A recommendation that silently reverses between two readings is worse than either version, because it destroys the estimator's ability to trust either one.